A maintainer of a Model Context Protocol (MCP) SDK has just implemented behavior from an upcoming specification release. Her SDK accepts only dated, released protocol versions during negotiation, and she suspects that her test runs never touch the new code.

SEP-2484 (created 2026-03-27), MCP's proposal requiring conformance tests for Standards Track SEPs, addresses this. New conformance scenarios target the conformance repository's draft spec-version tag for the upcoming release. Both the conformance harness and the SDK under test must recognize that draft tag as a negotiable protocol version, so that the new requirements are actually exercised.

Recognition on one side is not enough. She needs her SDK to treat the draft tag as a version it can negotiate, and she needs a harness that recognizes it too. Once the spec version is released, the scenario's tag is updated to the dated version.